**Upgraded the Anthropic TypeScript SDK to 0.122.0 and the type checker now rejects my container Skill entries typed as `BetaSkill`. Did the fields change?**

The fields are the same three: `type`, `skill_id`, and `version`. What changed is the name. On SDK releases that dropped the `skills-2025-10-02` header, including TypeScript 0.122.0, the beta Messages type for a Skill reference inside `container` is called `BetaContainerSkill`. Rename the annotation and the data you build stays as it was.

`BetaSkill` still exists, which explains the confusing mismatch: it now describes the Skill resource that the Skills API returns. The pair mirrors the non-beta types, where `Skill` is the resource and `ContainerSkill` is the reference in a Messages request.